`--transport sse` is the `claude mcp add` option that connects Claude Code to a remote MCP (Model Context Protocol) server over Server-Sent Events. Use it on Claude Code versions before v2.1.265, which don't switch from HTTP to SSE automatically, or whenever you want to connect over SSE directly. An authentication header goes in `--header`. The SSE transport is deprecated, and HTTP servers should be used where available.

```bash
claude mcp add --transport sse <name> <url>

claude mcp add --transport sse private-api https://api.company.com/sse \
  --header "X-API-Key: your-key-here"
```